`respondToBashCommands` chooses whether Claude replies after you run a shell command with the `!` prefix in Claude Code's input box. It is a Boolean accepted in any settings file, and its default of `true` means Claude Code adds the command's output to the conversation and Claude responds to it. With `false`, the output enters context with no reply, which lets you run several commands and then ask about them together.

```json
{
  "respondToBashCommands": false
}
```